**Q: Claude made my program workbook, but what I see in the chat looks pretty bare. No dropdowns, no color scales. Did it skip the formatting I asked for?**

Open the Excel file itself before you judge it. The preview that Claude shows in chat displays only the basic structure of the workbook, so it is not a reliable picture of the finished product. Several things don't appear in previews at all:

- Advanced formulas
- Conditional formatting with color scales
- Data validation dropdowns
- Frozen header rows
- Professional typography

The actual workbook is significantly more polished than the in-chat view suggests. Review the real file first, and base any revision requests to Claude on what you find there.